**Decision guide: handling a crowded inbox with Superhuman Mail in Claude**

Superhuman Mail, a plugin in the Claude marketplace for Gmail and Outlook, lists three features for staying on top of email: Auto Labels, Auto Drafts and Auto Archive. It also lists a set of named tools. The cases below match common inbox problems to the relevant feature or tools, with tools grouped by what their names indicate.

*When it is unclear which messages need an answer.* Auto Labels is the feature for this. It tells apart the emails that need a reply and the emails that are just FYI.

*When unimportant mail fills the inbox but should be kept.* Auto Archive fits, because it moves low-priority emails out of the inbox and does not delete them.

*When a message or sender is unwanted.* The inbox tools include `trash_thread`, `mark_spam` and `unsubscribe`, alongside `update_thread`.

*When something needs to be found or read.* The reading and search tools are `query_email_and_calendar`, `list_threads`, `get_thread`, `get_message`, `get_attachment`, `get_labels` and `list_splits`. Their names run from a broad query over email and calendar down to a single message or attachment.

*When the question concerns accounts or personalization.* Two tools apply by name: `list_accounts` and `update_personalization`.

*When the problem is the time spent replying.* Auto Drafts is the remaining feature of the three, and it is the one aimed at responses.